**Q: What was Quillit planning to build next with Claude?**

A: At the time of Anthropic's case study, Quillit planned to use Claude to streamline the entire research lifecycle. Quillit, Civicom's product for qualitative market researchers, was exploring two additions: an AI moderator for interviews, and PowerPoint generation from Quillit reports. The case study presents both as ideas under exploration rather than as released features. Quillit Product Manager Jason Deniega said, "Our work with Anthropic is just starting," and added that Quillit had had success using Claude for the market research industry.